`new(required…)` is how a value is built under the conventions in the `CLAUDE.md` of anthropic-sdk-rust, Anthropic's Rust SDK for the Claude API. The constructor takes what is required, and setters named after the field supply the rest. A list field has two kinds of method:

```text
tools([…])    replaces the list
add_tool(…)   appends to the list
```

The same conventions say that a helper which sends one request returns a `Call`.